Releases of MCP tunnels in Claude Enterprise are published with versions and digests. The Releases reference topic lists both. During an install or upgrade of the tunnel stack (the components an organization deploys to run a tunnel), Helm, cluster nodes and Docker connect to `us-docker.pkg.dev` or to the organization's own registry mirror over TCP port 443.